The OAuth flows guide of the partner-built Zoom plugin, in the anthropics/knowledge-work-plugins repository, implements Zoom's Device Authorization Flow in three steps. In step 1 the device requests a device code from Zoom. In step 2 it displays a short user code and a verification URL to the person using it. In step 3 it polls Zoom's token endpoint again and again until that person has authorized the app on a separate device, such as a phone or computer.